**How AI Fluency for Scientists progresses from planning to delegation**

The Claude Academy course AI Fluency for Scientists (beta) is arranged in six sections, in this order:

1. Lay the groundwork
2. Give AI the context and goals it needs
3. Build good habits for working with AI
4. Learn to work agentically
5. Find the edge of Claude's evolving capabilities
6. Set benchmarks for the progress that matters to you

Planning comes first. "Lay the groundwork" asks scientists to decide two things before they give an AI any of their work: how they will collaborate with it, and what data they feel comfortable sharing with it. Learners finish with an understanding of different approaches to collaboration and with their own rules for sharing.

Context comes next. The course observes that AIs tend to give generic answers unless they know something about the user's work. "Give AI the context and goals it needs" therefore shows what an AI has to know to be helpful and how to make that knowledge persist between sessions, so that the AI already knows the scientist's research, methods and goals.

After a section on working habits, the course turns to delegation. A chat has a built-in limit: the user directs every step, which means the AI saves time only while the user is there. Working agentically means handing over a whole workflow and knowing whether the result can be trusted. Learners leave "Learn to work agentically" with a tested skill that does part of their work the way they would do it.

The last two sections deal with change over time, first by exploring how far AI can go today and then by measuring new models against the scientist's own tasks.